**Bucket name taken, or bucket used by another organization**

Two failures in customer-owned storage setup on Google Cloud Storage (Enterprise Frontier Safeguards, beta) share a fix. One is a bucket name that's already taken. The other is **Test setup** in the Claude Console, or the Admin API activate request, reporting that another organization has used the bucket. Delete the storage destination, which is Anthropic's record of the bucket, and create and test a bucket again under a new name in a new empty folder. The key and roles from the first Terraform apply remain, and in the second case its bucket remains too.